# A letter to the engineer taking over customer billing

Welcome aboard. You now own our use of linked billing, the beta Claude API feature that lets a customer's Claude organization pay for the requests our app makes for them. Here is what I wish I had known in my first week.

Most of our traffic authenticates as the operator service account, the service account that operates our OAuth app, and sets `bill_to: "user_profile"` in `billing_policy`. Those requests carry two headers. One is the beta header `user-profiles-billing-2026-10-01`; without it you get `400 invalid_request_error` and no error code. The other is `anthropic-user-profile-id` with the customer's user profile ID; without it you get 400 `user_profile_required`.

Some traffic uses the customer's OAuth access token instead. Every refresh revokes the previous access token, so a request that still carries the old one fails with 401 `authentication_error`. The first time I read "revoked" in `error.message`, I assumed the customer had disconnected us. The word alone doesn't tell you that. Resend with their newest token, or refresh the OAuth tokens. Ask the customer to link again only when their profile shows **Unlinked**, when we have no refresh token for them, or when the refresh returns `invalid_grant`.

Resist writing to customers about 429 `enforced_spend_limit_reached` as well. It looks like their problem when it appears on their requests, but the spend cap that they set for our app isn't the cause. The limit reached is the monthly spend cap of our own organization's usage tier. It clears when we request and receive a higher monthly spend cap, or when the next month begins in UTC.

Since the feature is prerelease, expect endpoints, parameters and behavior to change.